**`ANTHROPIC_IDENTITY_TOKEN_FILE` for SDK and CLI calls**

`ANTHROPIC_IDENTITY_TOKEN_FILE` points to the file containing the federation JWT. It is one of the environment variables that hold the operator service account's federation settings, which SDK and CLI calls use to authenticate in Linked billing (beta; bills Claude API requests to a customer's organization). The operator service account is the developer's identity for those requests. `ANTHROPIC_AUTH_TOKEN` and `ANTHROPIC_API_KEY` each take priority over federation, so clear both where the calls run:

```bash
unset ANTHROPIC_AUTH_TOKEN ANTHROPIC_API_KEY
```